**A helper file left off the list**

Say the grader for a Claude app's eval calls a second script that nobody registered. An unreviewed edit to that script could alter scoring, and the round would run anyway, yielding numbers from a silently different eval. Had the script been registered, the same edit would have surfaced as a stopped round. The mechanism involved is the harness-approval gate of the `/claude-api hillclimb` runner, cleared with `--approve-harness`. It digests only what appears in `harness_paths` within `_state.json`, so the list should include all files the eval command executes.